Satispay was running two agentic pilots with Claude, according to Anthropic's case study. In issue-to-PR automation, Claude drafted pull requests from tickets filed by other teams, and engineers owned the review and the merge. Agentic fraud investigation moved a workflow tied directly to financial loss from human-in-every-step to agent-led, with people kept in the loop on decisions that warrant it. CTO Fabio Rapposelli said the work ahead was understanding which decisions genuinely need a person.